# Commit history, annotated: a housing research agent's web search settings

These three commit messages come from a service that uses Claude's web search tool.

**1. Stop returning raw search content from the nightly job**

The job calls the Messages API and never reads the search blocks. Its tools array is now:

```json
{
  "tools": [
    {
      "type": "web_search_20260318",
      "name": "web_search",
      "response_inclusion": "excluded"
    }
  ]
}
```

The `type` moved up from `web_search_20260209`, because that version and `web_search_20250305` don't take `response_inclusion`. Continuation logic is untouched. The setting only removes blocks consumed by a code execution call that completed in the same response. Results from direct searches, and from code execution calls that paused partway, always come back whole so the next request can carry them.

**2. Localize results for Bay Area users**

The tool entry gains this field:

```json
{
  "user_location": {
    "type": "approximate",
    "city": "San Francisco",
    "region": "California",
    "country": "US",
    "timezone": "America/Los_Angeles"
  }
}
```

`approximate` is the only permitted `type`. All four location fields are filled in here, though any single one of `city`, `region`, `country` or `timezone` satisfies the requirement. Country values follow ISO 3166-1 alpha-2 (two letters), and time zones are IANA IDs.

**3. Mirror the location in the Managed Agents prototype**

Claude Managed Agents turns web search on by default in the agent toolset. The location goes on that toolset's `web_search` entry, which accepts `user_location`. A future domain list belongs on the same entry, as either `allowed_domains` or `blocked_domains`. Managed Agents web search has no `max_uses`, so no search cap was added.